**Do I need one of the bigger Claude models to send images or use tools?**

*I figured vision and tool calling were reserved for the expensive tiers, and that Haiku was English text only.*

That assumption doesn't hold for the current lineup. Claude Fable 5.2, Claude Opus 5.6, Claude Sonnet 5.6 and Claude Haiku 5.5 all share these capabilities: they accept text and images as input, return text as output, have multilingual capabilities, and support tool use. So an app that sends pictures, handles several languages or calls tools can run on Claude Haiku 5.5 (`claude-haiku-5-5`) too. The four models are positioned differently on capability, speed and price, from Claude Fable 5.2 as the most capable to Claude Haiku 5.5 as the fastest.